Compaction on demand and Resumable Messages are two beta features available for Claude on Amazon Bedrock's `bedrock-runtime` endpoint. Both are reached through the InvokeModel API. Compaction on demand, which summarizes a conversation, carries a further condition: it works on supported models only. It must be called with InvokeModel, not with the Converse API.